**Why the backup comes before the migration**

Self-hosted Claude Managed Agents keeps its session history in a database. Upgrading to release 0.20.0 from an earlier one runs a migration, a schema change that can't be undone, and that explains the order of the last part of the procedure. After running work has been stopped, three stages remain. The operator first takes an encrypted backup. Next the new release is started, and it migrates the database before it brings up the server. Finally a test session shows whether the result works. A patch release, in which only the third number changes, has no migration, so its backup can be skipped.

Encryption is part of the backup because anyone holding an unencrypted dump could read every session's history as plain text. The `pg_dump` output therefore goes straight through a pipe into the `age` encryption tool (version 1.4.0 or later). The receiving end of the pipe is the same on Kubernetes and on Docker Compose:

```bash
age -r "$(cat cma-backup.agepub)" -o cma_server-<old-version>.dump.age
```

Here `cma-backup.agepub` is the public half of the backup key, and `<old-version>` is the number of the release being replaced. Since `age` writes over any file that already has the output name, the name has to be an unused one.

An error of any kind during this stage makes the backup unusable. The operator stays at this stage, corrects the cause and takes the backup again. Testing the backup to see that it loads is available as an optional confirmation.

One conditional task sits between the first and second stages. A deployment whose encryption key was ever rotated because it might have leaked gets its signing key replaced at this point, with the backup made and the new release not yet started.